Tone and glossary in a draft AI usage policy depend on who will read it, whether that is all staff, the legal team only, or attorneys plus staff, and on whether a client-facing version is also needed. Which published model policies get searched depends on the setting: a law firm, in-house legal at a company, a legal aid organization or clinic, or government. Audience and deployment context are therefore the two inputs Claude is told to ask for, after the sections are chosen, under Anthropic's policy-starter skill (ai-governance-legal plugin, claude-for-legal repository).